**Q: Can Claude Desktop use Bedrock Mantle for inference? If so, I assume there's a whole new set of Mantle config keys to learn.**

Bedrock Mantle became an inference provider option for third-party (3P) deployments in Claude Desktop v1.13576.0, released 2026-06-16. For the region and base URL, there is nothing new to learn, since Mantle reuses two managed configuration keys that already existed: `inferenceBedrockRegion` and `inferenceBedrockBaseUrl`.

Authentication works in one of two ways. Bedrock Mantle accepts either a bearer token or a credential helper. An administrator who picks Mantle as the provider therefore sets those two familiar Bedrock keys and chooses between the two authentication methods.